Zero Data Retention, abbreviated ZDR, is available for Claude's web search tool, and restrictions apply to Covered Models. Versions `web_search_20260209` and later are an exception by default: they use dynamic filtering, which runs code over search results, and so they are not eligible for Legacy ZDR, EFS ZDR or HIPAA readiness. Dynamic filtering is disabled through a field on the tool:

```json
{
  "type": "web_search_20260209",
  "name": "web_search",
  "allowed_callers": ["direct"]
}
```